**Main features of the Stripe plugin for Claude?**

The listing in the Claude plugin marketplace names three key features. The first is error explanation, which comes with code examples written in your own programming language. The second is a set of test card references, organized by scenario. The third is guidance on modern Stripe APIs, with CheckoutSessions, PaymentIntents and the Billing APIs given as examples. Two commands match the first two features: `/explain-error` takes a Stripe error code or message, and `/test-cards` brings up test card numbers.